**Will my existing data get encrypted with the new key?**

*We've been using Claude for a while and already have data stored. When we add our own encryption key, does all of that older data come under it too?*

It doesn't. A customer-managed encryption key (CMEK) is a key you create in AWS KMS, Google Cloud KMS, or Azure Key Vault and that Anthropic uses for certain data at rest. Its protection applies only to data written after the key takes effect. Anything stored before that point isn't protected by your key. The dividing line is the moment the key takes effect, so use that moment when working out which data your key covers.